The `sub` claim is the user identifier in the ID token that `auth.claude.com` issues when someone uses signing in with Claude, the beta option that lets people sign up for a connector developer's product with their Claude account. The ID token holds the details that the person approved, and `sub` is one of them. Its value stays the same every time that person signs in through the same OAuth app, the app that the developer creates in the Claude Console. A developer's authorization server therefore uses `sub` to find the person's account.